**Decision guide: evaluating the Prior Authorization Review Skill at a payer**

The Prior Authorization Review Skill in Anthropic's Claude for Healthcare plugin drafts recommendations on prior authorization requests. Four questions help a team decide whether and how to evaluate it.

**Is the organization a target user?** The skill's README addresses health insurance payer organizations: Medicare Advantage, Commercial, and Medicaid MCOs. The value it states for them is consistent, auditable decision-making, structured documentation for review processes, and more room for clinical reviewers to focus on complex cases.

**Whose coverage policies govern the request?** The skill takes its policies from Medicare LCDs/NCDs (local and national coverage determinations) through the CMS Coverage MCP Connector. In a review for a commercial or Medicare Advantage plan, payer-specific policies may differ, and the skill does not apply them. This limit holds even though both plan types are among the target users.

**Does the team expect denial recommendations?** In default mode the skill recommends only APPROVE or PEND and never DENY. The decision logic is configurable in the skill's `rubric.md` file.

**What systems will it run against?** The plugin is experimental and provided as-is for evaluation against test or sandbox systems. It has not been validated for clinical use and is not a medical device. Patient-care or coverage decisions should not be driven by it without qualified human review.

A team that proceeds installs the plugin with two commands, in this order:

```
/plugin marketplace add anthropics/healthcare
/plugin install healthcare@healthcare
```